Tomás loops over everything his Claude agent emits and sees requests to add checklist items, yet he never sees the replies. His code inspects only the messages that Claude writes.

In the Python Agent SDK, the two halves of a tool exchange travel in different message types. Tool calls are `ToolUseBlock` items in `AssistantMessage.content`. Tool results are `ToolResultBlock` items in `UserMessage.content`, which a todo tracker reads after confirming that the content is a list. Inside his tracker class, where `handle_tool_use` and `handle_tool_result` are his own methods:

```python
if isinstance(message, AssistantMessage):
    for block in message.content:
        if isinstance(block, ToolUseBlock):
            self.handle_tool_use(block)
if isinstance(message, UserMessage) and isinstance(message.content, list):
    for block in message.content:
        if isinstance(block, ToolResultBlock):
            self.handle_tool_result(block, message.tool_use_result)
```

Calls such as `TaskCreate` appear only in sessions that have the task-tracking tools. These are default on Claude Opus 4.7, Claude Sonnet 4.6, Claude Haiku 4.5 and earlier models, and opt-in elsewhere.